The worked example in Anthropic's cookbook shows how few Claude API cost levers suit a single workload. Tool search was ruled out because the tool schemas were too small. Context editing and compaction were ruled out because the loops were too short, and code execution had no numeric work to do. The levers that came closest on cost each gave back a correct answer. Profiling the workload's costs first keeps optimization from being blind.